**Does Sign in with Claude let my customers pay for their own Claude usage?**

*My platform calls Claude for customers. I figured that once they log in with their Claude account, I could charge the usage to them.*

Signing in doesn't do that. Sign in with Claude, in beta, handles sign-up and sign-in: your app gets an app-specific ID and can ask for a name and email address. It gives you no access to the person's Claude billing, plan, or data.

The option that matches your goal is linked billing, which a platform offers in order to bill customers' Claude usage to the customers' own organization. Look into offering linked billing in your platform for the charges, and use Sign in with Claude for logins.